**Service account is already in the Anthropic workspace. How do I bring that membership under Terraform?**

Import it. The `anthropic_workspace_service_account` resource in the Anthropic Terraform provider (public beta) supports import of an existing workspace membership. The import ID joins two values with a slash: the workspace ID first, then the service account ID. With the `terraform import` command, it looks like this:

```shell
terraform import anthropic_workspace_service_account.example_workspace_service_account '<workspace_id>/<service_account_id>'
```

Replace `<workspace_id>` and `<service_account_id>` with your real IDs. The name `example_workspace_service_account` comes from the documented example, so use the name of your own resource block in its place.